The HTTPS routes of `cma-dispatcher` (anthropics/anthropic-cli) match on exact path and exact method. `GET /healthz` is unauthenticated and answers 200. `GET /work-item`, through which a sandbox pod collects its CMA work item, authenticates by the identity model of the path in use: a projected service-account token on the claim path (`sandbox_claim`) or a per-sandbox nonce on the direct path (`direct`). Nothing but the resolved pod UID selects the work item.